**Keeping closed-won customers off the call list**

A customer whose deal is already closed-won should not come back as a prospect to phone. That can happen when a working lead list from Zoho CRM includes converted leads, which are leads Zoho has turned into Contact, Account and Deal records. To prevent it, the CRM-of-record reference in Anthropic's Small Business plugin (knowledge-work-plugins repository) instructs skills to request the list with the following setting, which is the default:

```
converted=false
```